About an hour is how quickly end customers can start seeing refusals after one kind of outage in Enterprise Frontier Safeguards (EFS, beta) on Claude Models on Google Cloud (Google managed). The refusals aren't limited to particular models: the affected customers' requests to any Claude model can be turned away, and this can last until the failed resource is working again. The resource in question is the encryption key that the project's end customers share for a region.